**Q: We switched on the Claude API option that drops invalid thinking blocks, expecting the bill to shrink. It grew. How?**

Two costs can outweigh the saving. On models that run the preserved-thinking check, a thinking block is bound to its conversation, and edits to `system`, `tools` or earlier messages invalidate it. The opt-in behavior you enabled (it needs a beta header) drops those blocks instead of rejecting the request, and the dropped blocks are not billed.

A dropped block is also a cache-breaker, though: the messages cache changes from that block onward. On top of that, the model may think again to rebuild the reasoning it lost. Together these can make the session cost more. The fix is to remove the edits: hold `system` and `tools` fixed and only append to `messages`.